Luis, a sales rep whose company is on a Claude Team plan, finds the CRM he uses in Claude's catalog of apps but sees no way to link it. He has been drafting an email to IT and wondering who is even in charge.

The Connectors Directory, the catalog of MCP servers (connectors), handles this without email. On Team plans, a member who lacks permission to enable connectors gets a **Request** button on each directory connector in place of a connect action. When Luis selects **Request**, it goes to his organization's Owners, and the button reads **Requested** for as long as the request is pending. An Owner can enable the connector for the organization or dismiss the request, and Claude shows Luis the outcome the next time he opens the connectors directory.